**No automatic file or repository delivery on your own compute**

Running agent sessions on infrastructure that you operate shifts one job to you: delivering each session's inputs. In Claude Managed Agents, which is in beta, a self-hosted sandbox gets no mounted files and no mounted GitHub repository from Anthropic. A team whose agent summarizes a different spreadsheet in every session must copy that spreadsheet in with its own launch code. That code is the spawn script, or `--on-work` handler, which runs when a session's work is claimed.